Someone who wants to work alongside Claude in a shared workspace, or who has a task that will run for a long time, is describing the purpose of Claude Cowork. The Claude Help Center sums the product up in one line: "Collaborate with Claude on shared workspaces and long-running tasks." Cowork is the Anthropic product name that goes with that kind of collaboration.